**Q: I've administered Request Tracker for a long time, and half my questions are about queues and people rather than individual tickets. What does the Claude plugin give me there?**

Five tools cover that area in the RT (Request Tracker) plugin, an MCP (Model Context Protocol) server listed in the Claude marketplace. Three of them concern queues:

- `get_queue`
- `list_queues`
- `get_queue_fields`

The other two concern users:

- `lookup_user`
- `get_current_user`

The plugin's listing describes this capability as "looking up queues and users". Like the rest of the server's 17 listed tools, these work with a live RT (Request Tracker) instance connected to Claude via the REST2 API.